**Q: Reviewing a pull request: the comment says `thinking` "configures both models" when the advisor tool is present. Accurate?**

The comment is wrong. When a Claude API request lists the advisor tool in `tools`, the `thinking` field applies to the executor only. The advisor isn't configured by it.

So with a setting like this one, it's the executor that gets adaptive thinking with summarized display:

```json
{"thinking": {"type": "adaptive", "display": "summarized"}}
```

Editing `type` or `display` there changes nothing about the advisor's configuration. Ask the author to reword the comment so that it says `thinking` covers the executor alone.